`computer_toolset_20260801` is the computer use toolset to send to Claude Fable 5.2 (`claude-fable-5-2`). It takes the place of the earlier tool, `computer_20251124`, which this model answers with a 400 error on all platforms but one. The single exception is Amazon Bedrock. The rejection of the older tool is one of the four breaking changes between Claude Fable 5.1 and Claude Fable 5.2.